**What is `inline-tools-2026-09-15` for?**

It's a Claude API beta that helps when tools change partway through a conversation. On models with preserved thinking, such as Claude Fable 5.1 and Claude Opus 5.5, the set of `tools` is part of what each `thinking` block's `signature` records. A tool list that grows when a plugin connects is therefore an edit, which loses later reasoning or fails the request.

The beta provides an append-only form, one that changes nothing already sent, for three situations: tools learned mid-session, a tool whose definition changes under the same name, and connectors that re-list their tools. Check that it's available on your platform first, then measure it against your existing approach.